A verifier that supports none of the signing algorithms ends up requiring no keys, and an empty requirement list is not a pass: the freshly fetched checkpoint is refused. The same outcome follows when the key set served by the Compliance API lacks a key that must sign. It also follows when such a key's signature line is absent or its signature is invalid. These are the rejection conditions for newly fetched checkpoints, the signed Merkle commitments of Anthropic's Access Transparency transparency log, which is in beta.